`ANTHROPIC_FOUNDRY_RESOURCE` is the environment variable that holds the Microsoft Foundry resource name for the Claude Code CLI. It is the setting to inspect when requests fail with repeated connection errors on the first prompt. The value has to be the actual name of the resource created in the Microsoft Foundry portal, not a placeholder. Claude Code connects to the Azure resource on the first prompt, and it forms the endpoint URL from this variable, so a leftover placeholder sends requests to a host that doesn't exist.